A support manager discusses a customer escalation with Claude in her team's Slack channel. The outcome depends on an engineering thread in a different channel, which Claude read earlier without posting in it. She has been copying each engineering update across by hand so that the escalation conversation stays current.

Claude Tag, where people mention Claude in Slack, covers this. In the Claude Code 2.1.288 release of October 2, 2026, Claude Tag was improved so that Claude also followed a related Slack thread in another channel that it had only read. Updates in that thread then reached the conversation that depends on them.

Having read the related thread is enough, and Claude does not need to have replied in it. For the manager, once Claude has read the engineering thread, later updates posted there reach her escalation conversation without her relaying them.